**Budget cap reached, and one thread is also sitting on `requires_action`. Which takes priority for the session?**

`requires_action` does. In a Claude Managed Agents (beta) multiagent session, the budget is a single cap shared by all threads, each thread being one agent's isolated event stream. When that cap has been reached and a thread is waiting on `requires_action`, the waiting thread outranks the cap at the session level.

Code that expects the budget to be the deciding condition for the session whenever the cap is hit will be wrong in this case. To see which threads the cap has paused, read the per-thread events: each paused thread is reported as `session.thread_status_idle` with `stop_reason: budget_reached`, and threads pause independently of one another.